An exact match between the report's numbers and the financial model is one of the last things confirmed on an equity research initiation report built with the initiating-coverage skill. Every citation must also work as a clickable hyperlink, and the page, word, chart and table totals must fall within their specified ranges. Together these items form the final verification checklist of Task 5, Report Assembly, in the anthropics/financial-services repository.